When a Claude Cowork draft should follow your own structure and voice, give Claude something to match by placing an example you like in the folder it works from. When you want to know which parts to check first, include the words "flag anything you're not confident about" in your request. These two habits, supplying an example and requesting uncertainty flags, lead to a better account brief draft.